The Canopy build plan is the file `prompts/canopy/BUILD_PLAN.md` in Anthropic's GitHub repository anthropics/riv2025-long-horizon-coding-agent-demo. It specifies Canopy, a JIRA-like project management application, for an autonomous coding agent to build. The repository was made for the AWS re:Invent 2025 demo and is now archived, no longer maintained, and provided as-is for reference. The plan sorts its success criteria for the finished app into five categories: functionality, user experience, technical quality, visual design and build.